A contracts team with high deal volume that wants fewer, more confident playbook proposals from Anthropic's commercial-legal plugin is advised to raise one number, and a team that wants earlier signals is advised to lower it. That number is the threshold, written in the template as `pattern_threshold: 5`. Beside it is `lookback_months: 12`. The pair makes up the Playbook monitor settings in the practice profile, the editable team document produced by the plugin's cold-start-interview skill.